**A small read-and-update MCP server to learn from**

Two tools and one dictionary make up the teaching example that Claude Academy uses for MCP tool definitions in Python. One tool returns a document's contents, and the other changes them with find-and-replace. Storage is an in-memory dictionary called `docs` that maps document IDs to content, so `docs[doc_id]` yields a document's text. The code targets version 1 of the MCP Python SDK, and the server is named DocumentMCP when it is created with `FastMCP`.